`--budget null` is the CLI form for removing the per-run spending cap, the `budget`, from a scheduled deployment in Claude Managed Agents (beta). The JSON equivalent is `"budget": null`. Python writes `budget=None`, TypeScript `budget: null`, Ruby `budget: nil` and C# `Budget = null`. Removal is reversible on a deployment, which can receive a new budget later. Sessions differ on this point: after a session's budget is removed, it cannot be set again.